**I've been assuming that every click from the `computer` toolset in the Claude Messages API is issued by the model itself. Is that safe?**

No, that assumption leaves out one case. A call can come from the model directly, or from a server tool acting on the model's behalf. The tool use blocks of the `computer` toolset, the objects that represent individual tool calls, record this in the `caller` field, whose type is `ToolUseCaller`. Its description reads: "Which party invoked the tool call: the model directly, or a server tool on its behalf." The field appears on `ComputerLeftClickToolUseBlock`, `ComputerMouseMoveToolUseBlock`, `ComputerRightClickToolUseBlock` and the other mouse blocks, so reading `caller` tells you which of the two parties made a given call.